**How does the subpoena-triage skill lay out possible objections, and can I copy them straight into a letter?**

The memo template of the subpoena-triage skill in Anthropic's claude-for-legal repository presents objections as a table:

```markdown
| Objection | Legal basis | Applies to | Strength | SME verified? |
|---|---|---|---|---|
| Relevance | [rule] | [categories] | [strong/reasonable/weak] | [ ] |
| Burden | [rule] | [categories] | | [ ] |
| Privilege | A/C, WP | [all producing docs] | strong (always) | [ ] |
| Duplicative | [rule/doctrine] | [if applicable] | | [ ] |
| [other] | | | | [ ] |
```

Only the privilege row, based on attorney-client privilege (A/C) and work product (WP), comes pre-rated, as "strong (always)". You should not copy the rows unchecked. The template requires `[SME VERIFY]`, its expert-verification step, on every row, privilege included, for jurisdiction, rule currency and waiver risk before an objection is asserted in writing.